**Keep, Refine or Drop: Reading a Project's Risk Profile**

This guide follows the Risk Assessment and Assumption Analysis skill in Anthropic's Bio-Research plugin. It applies once every project assumption has a risk level from 1 (very likely to hold) to 5 (very unlikely) and a time to test in months. Levels 4 and 5 count as high risk. In Phase 4, Risk Profile Evaluation, Claude is instructed to look for the patterns below.

**Check for the four red flags.**
- *The Late High-Risk Problem:* a level 4-5 assumption won't read out until more than 18 months in.
- *The Multiple Miracles:* more than 2-3 assumptions sit at level 4-5.
- *The Dependency Chain:* high-risk assumptions are stacked in sequence.
- *The Ostrich Pattern:* the plan starts with low-risk work and avoids the high-risk tests.

**Check for the four green lights.**
- *Early Go/No-Go:* the highest-risk assumption is testable in under 6 months.
- *Multiple Candidates:* several different outcomes would let the project succeed.
- *Graceful Degradation:* if one assumption fails, another offers an alternative path.
- *Risk Distribution:* high-risk assumptions are balanced across the timeline.

**Then decide.**
- If a level 5 assumption lies three years out, the skill's rule of thumb is to pick another project.
- If success requires multiple miracles, avoid the project or refine it.
- If a high-risk assumption won't read out for more than 2 years, the skill calls the project problematic.
- For each level 4-5 assumption, move to Phase 5, where Claude helps develop mitigation strategies.

The skill warns that people tend to stay in a safe local space, work laterally and postpone existential risks, like an ostrich with its head in the sand.